**Q: Honest question from someone who's been burned by made-up numbers: if a tax bracket or deduction is missing from the data, is Claude allowed to work it out?**

Not under this skill. The estate-and-tax-brief skill in Anthropic's Claude for Financial Advisors plugin has a rule called "Cite, never compute". It tells Claude never to recompute, estimate or fill in a tax constant it wasn't given. Every tax figure is one the connected system reported for the applicable tax year, and it must be attributed to the return or report section an advisor would recognize, for example "the 2024 federal return shows". If a constant for a future year comes back projected rather than published, Claude must say so explicitly wherever that figure appears.